# How to track down a Claude Code session that won't resume by ID

Use these steps when `claude --resume <session-id>` answers `No conversation found with session ID`.

1. **Go to the machine where the session ran.** Claude Code keeps session transcripts locally, so an ID from your desktop does not resolve on your laptop.

2. **For an interactive session, browse the picker.** Start the command with no ID to open the session picker, the list of saved sessions:

   ```bash
   claude --resume
   ```

   Press `Ctrl+A` to widen the list to every project on this machine, then select the session you want.

3. **For a `claude -p` or Agent SDK session, check the ID instead.** Sessions created either way are absent from the picker, so browsing will not find them. Compare the ID you typed with the `session_id` that the original run printed. For a non-interactive run, that value is the `session_id` field of the `--output-format json` output.

4. **Look for copied project directories.** If you duplicated a project directory under `~/.claude/projects`, two transcripts may share one session ID. In that situation Claude Code reports the same "no conversation found" error, because it won't arbitrarily choose a copy to resume.